Four moments in a Claude session trigger hooks in one phone-calling plugin. The opening of a session fires SessionStart, the submission of a prompt fires UserPromptSubmit, the end of Claude's response fires Stop, and the close of the session fires SessionEnd. All four ship with /call Me, the Claude marketplace plugin that calls or texts the user's iPhone or Android phone when Claude needs them.